# The life of a create request, in three stages

A plugin enters a Claude Enterprise organization through one Plugins API call, `POST /v1/organizations/plugins`, made with an Enterprise Admin API key.

**Stage 1: the client builds the body.** The encoding is `multipart/form-data`. The `files[]` field carries the content, either as one `.zip` or `.plugin` archive or as a separate part for each file. With separate parts, each file name must be the file's path within the plugin. The manifest, the file in which a plugin declares itself, is found as `.claude-plugin/plugin.json` and is missed when it arrives as `plugin.json`. A client that cannot set paths should send an archive. Two optional fields complete the body: `marketplace_id` and `release_notes`. The notes hold up to 5,000 characters, appear in claude.ai's version history, and are returned on the version.

**Stage 2: the upload is checked.** A request body above 200 MB gets `413`, and content that breaks the upload requirements gets `400`. The `name`, `display_name`, `description` and `manifest_version` are read from the uploaded files.

**Stage 3: the plugin is returned.** The call has created both the plugin and its first version, which is now the served version, meaning the one members receive. An excerpt from a sample response:

```json
{
  "served_version_id": "pluginver_01Km7tL4pR9xF5sU2zV3jP6q",
  "served_version_pinned": false,
  "latest_version_id": "pluginver_01Km7tL4pR9xF5sU2zV3jP6q",
  "organization_installation_preference": "available",
  "organization_installation_preference_inherited": true,
  "content_scan": { "status": "processing", "assessment": null, "reason": null }
}
```

The two version IDs match, and the installation setting is inherited from the marketplace's default. When content scanning is on, `processing` means the verdict is still to come and arrives asynchronously.